# Lab: a first Python message, then a change of model

In this lab you send a Messages API request through Claude Models on Google Cloud (Anthropic managed) with the beta Python client. It assumes a subscribed project with completed Anthropic organization setup, the `roles/claude.user` role, and working Application Default Credentials (Google's credential lookup).

**Prepare the environment.**

```bash
pip install -U "anthropic[google_cloud]"
export ANTHROPIC_GOOGLE_CLOUD_PROJECT="my-project-id"
export ANTHROPIC_GOOGLE_CLOUD_WORKSPACE_ID="wrkspc_01AbCdEf23GhIj"
```

**Send the request.** If you have a zero data retention (ZDR) arrangement, first check that it applies to Claude Opus 5.6, the model used here.

```python
from anthropic import AnthropicGoogleCloud

client = AnthropicGoogleCloud()

message = client.messages.create(
    model="claude-opus-5-6",
    max_tokens=1024,
    messages=[{"role": "user", "content": "Hello, Claude"}],
)
print(message)
```

**Try another model.** Replace the `model` value with a different ID that the offering lists. The Sonnet choices are `claude-sonnet-5-6`, `claude-sonnet-5-5`, `claude-sonnet-5`, and `claude-sonnet-4-6`. Haiku has `claude-haiku-5-5` and `claude-haiku-4-5-20251001`. Earlier Opus models are `claude-opus-5-5`, `claude-opus-5`, `claude-opus-4-8`, `claude-opus-4-7`, and `claude-opus-4-6`. The offering also lists `claude-opus-4-5-20251101`, which is deprecated.

**Adapt a sample written for the Claude API.** Such a sample creates the Claude API client and reads an API key. The import line and the `client = AnthropicGoogleCloud()` line above take the place of its import and constructor.

**Extension.** A cURL sample has no constructor to replace, so it takes three edits. Point it at the project-scoped base URL on `claude.googleapis.com`, send a Google access token as `Authorization: Bearer` in place of `x-api-key`, and carry the workspace ID in the URL with no `anthropic-workspace-id` header.